A helpdesk technician, Sofia, gets a puzzling ticket. A developer has a screenshot of Claude Code saying his model was `saved as your default for new sessions`, yet each new session starts on the previous model.

The Claude Code version is the first thing to check. Before v2.1.265, the model switch notice reported `saved as your default for new sessions` even when the write to the user settings file, `~/.claude/settings.json`, had failed. On those versions, the screenshot doesn't prove that anything was saved.

From v2.1.265 on, a failed write is reported as "for this session only · couldn't save it as your default", followed by the reason. Sofia can look for the causes that this newer notice names: a settings file that can't be written, or one that isn't valid JSON. Once the file is fixed, the developer switches models again.